The Anthropic guide "Zero Trust for AI agents" treats AI-accelerated threats as a present matter, stating, "This is not a future concern." Its reason is that AI models can already find serious vulnerabilities. The guide specifies that these are vulnerabilities that traditional tooling and human reviewers have missed for years, so the capability it describes exists today.